A new engineer is mapping permissions for a multi-part research agent and asks a simple question: which piece is allowed to create or change files?

For the `market-researcher` managed-agent template in Anthropic's GitHub repository anthropics/financial-services, the answer is `note-writer`. It is designated the Write-holder, meaning it is the tier that holds the `Write` tool. Its tools are `Read`, `Write` and `Edit`. It has no connectors, so it does not reach CapIQ or FactSet, and it does not touch untrusted documents.

The arrangement follows from the template's three-tier isolation. Third-party reports and issuer materials are untrusted, and they go to `sector-reader`, which has only `Read` and `Grep`. The middle tier, `comps-spreader` and the orchestrator, has `Read`, `Grep`, `Glob` and `Agent`. On the engineer's map, `Write` and `Edit` appear once, beside `note-writer`, away from the untrusted material.